Multiagent orchestration in Claude Managed Agents (beta) can replace Claude API calls that code in a `limited` sandbox makes to pass work between agents. Two conditions apply. The agents must be able to run in the session's organization, which is the one running the session, and they must be able to safely share a single sandbox along with its files and vault credentials. When either condition fails, pick another way to move the call.